Marta builds container images with rootless Podman on a Linux workstation. Her builds fail when Claude Code runs them as sandboxed commands. She has read that `sandbox.allowNestedUserNamespaces` lets sandboxed commands create user namespaces, and she plans to switch it on.

That key is the wrong fix for her tool. The Claude Code sandbox stops rootless Podman and Buildah in other ways besides blocking user namespaces, so allowing namespaces doesn't remove every obstacle. It would also loosen Bash sandboxing, to the point where code from a sandboxed command can end up running outside the sandbox.

The setting meant for her case is `sandbox.excludedCommands`, which lists commands that Claude Code runs outside the sandbox. Marta adds her Podman command there and leaves `allowNestedUserNamespaces` at its default of `false`. A colleague who uses Buildah should take the same route.